**What is admin.claude.com for when creating compliance keys?**

*I've always made Compliance Access Keys in claude.ai's API settings. Someone told me to use admin.claude.com for a tenant-wide key. Is that just another route to the same thing?*

The two routes produce different coverage. Following the API settings steps in claude.ai gives you a key for a single organization, and it can access that organization only. A key that can access every organization under a Claude Enterprise parent organization is a parent-organization key, and you create it under Centralized Management at admin.claude.com instead.

Settle this before creating anything, because the organizations that a Compliance Access Key covers are set at creation. A single-organization key can't be widened afterwards, so tenant-wide access takes a new parent-organization key.